Does a product count as customer-facing when nobody pays for it, or when its users never type a prompt to the model? For a cloud account that you link in Anthropic's Verification Portal, it does. What matters is who uses the product or service. If those people are outside your business, and the portal asks what your AWS account or Google Cloud project is used for, answer **Customer use**.